A developer filling in `subagents.predefined_agents` or `workflows.predefined_agents` for a Claude Managed Agents (beta) agent should leave the mid-turn guidance model out of both lists. That model has its own place, the `advisor` member of the `multiagent` block. Because it sits apart from those lists, an agent with subagents can have an advisor, and so can an agent that has no roster at all.